Every month an office manager deletes lines by hand from the per-person Claude spending report, because it still lists accounts that have been deleted.

The Claude API's beta Get Cost By Dimension endpoint can drop those rows. Setting `exclude_deleted_users=true` (the default is false) omits rows whose `actor` is a `user_actor` with `deleted: true`. It requires `group_by[]=actor`.

```
GET /v1/organizations/analytics/cost?starting_at=2026-05-01T00:00:00Z&group_by[]=actor&exclude_deleted_users=true
```

Rows for other actor types, such as `service_account_actor`, are always kept, and so are rows whose `actor` is null. A page may contain fewer than `limit` rows, so a short page doesn't mean the report is finished. The script should check `has_more` and pass `next_page` as the `page` parameter to fetch the rest.